An advisor who requests only an analysis of a household's portfolio drift receives a document with no draft plan and no before-and-after allocation table. Those pieces belong to a full rebalance prep, so on an analysis-only pass both "Draft Rebalance Plan" and "Before / After" are omitted. The rule comes from the `drift-analysis.md` template of the portfolio-rebalance-review skill in Claude for Financial Advisors, a plugin from Anthropic.